**Q: Some of our on-call staff don't use a terminal. What are the steps for pausing an agent from the console of a self-hosted Claude Managed Agents server?**

Two conditions come first: the console on your server must show risk detection, and the agent must be neither archived nor already paused. When both hold, the steps are:

1. Go to **Agents** and open the agent.
2. Read the agent ID in the URL and make sure it is the one you mean.
3. Click **Pause agent**, then confirm.

Otherwise, someone has to send the HTTP request to `/v1/agents/{agent_id}/pause`. Tell your staff why the ID check matters: a pause ends the sandboxes of the agent's sessions, idle ones included, and unpausing doesn't restore their processes, logs, or files outside a `/workspace` volume.